The law-student `cold-start-interview` skill in Anthropic's claude-for-legal repository sets rules for reporting on connectors. It tells Claude to report ✓ only if an MCP tool call actually succeeded. A connector that is configured but untested is to be marked ⚪, with a one-line how-to for confirming it. Reporting ✓ from `.mcp.json` declarations alone is forbidden, because that misleads users into thinking something is wired up when it isn't.